**Q: Where do I set the model for Claude Duet, and does it only change chat?**

You choose it in Settings, and it covers more than chat. According to the Claude changelog entry of December 21, 2026, both the model and the effort level for Claude Duet are picked in Settings, and your choice applies to chat and to tasks that you start. A conversation with Claude Duet and a task you begin yourself both follow the selection you made there. Choosing a model and effort level is available on Pro, Max, and Ultra plans, and on Team plans when your organization's settings allow it.